`event_deltas[]` is the query parameter that opts a Claude Managed Agents stream into event deltas, which are previews of text as the model generates it. The session-level stream already accepted it, and on July 22, 2026 session thread streams began accepting it too:

```http
GET /v1/sessions/{session_id}/threads/{thread_id}/stream
```

On this endpoint the parameter previews a subagent's text. A connection shows previews only for the thread that it is reading.